Noor, a security engineer, gets an alert from her own monitoring that a check on the company's Claude organization has failed. She looks at the reported value, can't see what is wrong with it, and wonders whether her script has a bug.

Her script reads the Compliance API endpoint `GET /v1/compliance/organizations/{organization_id}/security_posture`. There, a control `status` of `failed` means that the current value does not meet the recommended value. It has an exception: an attestation, meaning a person's recorded sign-off, of a kind that this endpoint does not return can also give a control this status.

Noor can start by reading `current_value` beside `desired_state`. A null `attestation` field won't rule out the second cause, because null does not prove that nobody has attested. For a similar reason, a control can have the `failed` rating while the Security posture page shows it as Passed.